An administrator of a Claude plugin marketplace has one external plugin that she wants listed without fixing it to a particular commit, while every other entry stays subject to the pinning rule.

The `sha-exempt` input of the `validate-plugins` action in anthropics/claude-plugins-community serves this purpose. Invariant I5, one of the action's policy rules, requires every external plugin to have a 40-character lowercase hex `sha`. Plugins named in `sha-exempt` are allowed to omit `source.sha`. The input is empty by default.

The exemption has limits. It excuses only a missing value, so a malformed SHA still fails even for a listed plugin. She should also pair it with the same list on the companion `bump-plugin-shas` action, which discovers stale external SHAs and opens a PR, so that both actions are configured with identical names.